**Briefing: Claude Meetings enters beta**

Anthropic announced on November 12, 2026 that Claude Meetings was available in beta. The rollout covers two Claude plans, Team and Enterprise.

*What it is.* Claude Meetings brings Claude into Google Meet calls. Claude joins as a visible participant, so it appears on the call alongside the people attending. It writes the meeting notes and the action items, which means that no one on the call has to take on that job.

*What Claude does during a call.* Anthropic describes three activities for Claude once a team adds it to a Google Meet call:

- It writes notes.
- It answers questions.
- It builds docs live with the team.

*Who can't use it during the beta.* Being on a Team or Enterprise plan does not guarantee access. While Claude Meetings is in beta, some organizations can't use it. Anthropic names three such groups: organizations with zero data retention (ZDR), organizations with a HIPAA-ready configuration, and organizations with customer-managed encryption keys (CMEK). The announcement introduces these three with the word "including," so they are examples of excluded organizations and may not be the complete list. The restriction is stated for the beta period.